**What `acceptEdits` can still ask about**

`acceptEdits` mode in Claude Code auto-approves file edits and the filesystem commands `mkdir`, `touch`, `rm`, `rmdir`, `mv`, `cp`, and `sed`, but it doesn't remove permission prompts altogether. On your computer, a prompt can still appear for cases such as these:

* A path outside the working directory and `additionalDirectories`
* A write to a protected path
* An `rm` or `rmdir` recognized as a critical-path removal
* Any other Bash command that isn't in the built-in read-only set